After a late edit, nothing from Hana's Claude Code extension shows up anymore: no command, no drawing. The session itself carries on normally, so she almost misses that anything broke.

Her extension is a mod, and Claude Code skips a mod's module when it fails. She started her interactive session with `--plugin-dir`, so the report is a dim line in the transcript. It begins with the mod's name, followed by `hooks module did not load:` and a reason.

That line means Claude Code couldn't load the hooks module, the mod's code. One example is top-level code that threw an error while loading. For a syntax error, the reason gives the file and the line number, which leads Hana straight to a missing bracket. Whatever the reason says, the fix is to correct the error it names.